**JWT validation is set up in LiteLLM for Claude Desktop SSO, but a colleague who signed in with Entra still gets rejected by the gateway. What did I miss?**

Check whether that colleague has a LiteLLM user record, because LiteLLM rejects any user who lacks one. Separately, with `enforce_rbac` set to `true`, it refuses a token that doesn't identify a user. For Microsoft Entra ID, the settings look like this:

```yaml
general_settings:
  enable_jwt_auth: true
  litellm_jwtauth:
    user_id_jwt_field: oid
    enforce_rbac: true
```

You have two ways to supply the records. Create each one yourself, using the person's `oid` value as the user ID (with Okta, use `sub`). Alternatively, set things up so that user records are created at first sign-in. This step applies to LiteLLM only.